**My manager wants to see median latency improve before approving a call cap for our Claude agent. Fair test?**

It's the wrong yardstick. Levers such as trimming input, lowering effort or changing models shorten the typical task and its p90 (the time nine in ten tasks finish within), but none of them bounds the slowest tasks, the p99. Limits, retries and hedges exist for that tail. A call cap is a stop, a limit enforced outside the model, and it belongs above what healthy tasks need. Placed there, it rarely moves p50 or p90, so a flat median doesn't mean it failed. Judge it on the worst case, and check the eval for the answers lost when it fires.